Narrowing a report and splitting a report are independent choices in the beta Usage and Cost Analytics API on Claude Platform. A request can keep only one workspace's usage while grouping by service tier, or keep it without grouping at all. The narrowing is done by list filters, such as `workspace_ids` in the Python SDK, which exist for most of the groupable dimensions. A typo in a model filter fails silently, matching no usage and raising no error, so compare the name against the exact model ID.